A farm-equipment dealer has Claude build a searchable index from hundreds of service manuals, and a support tool answers technicians' questions from it. An engineer shortens the index-building instructions to save money, regenerates the index, and sees the eval score drop slightly. Was it the edit?

It is too early to say. The thing being tuned here is not a fixed prompt but a stochastic generation: two builds from identical instructions can come out differently. That spread is build variance, and a cost search must measure it before judging any edit to such an artifact.

The tool for this is a no-change rebuild control. The engineer rebuilds the index with the original instructions untouched and evaluates that build. The gap between unchanged builds shows how much movement rebuilding alone produces, and the edited build is then judged against it.